**Q: Is the Usage tab in Claude Code analytics a live feed? And what does it report for the organization as a whole?**

It isn't live; data on the Usage tab of Claude Code analytics refreshes daily. At the organization level it shows five metrics:

- **Lines of code accepted**: the total lines your team has accepted from Claude Code suggestions.
- **Suggestion accept rate**: the percentage of Claude Code suggestions your team accepts.
- **Activity trends**: active users and sessions, viewed day by day over time.
- **Lines accepted over time**: a daily breakdown of accepted code lines.
- **Top commands**: the Claude Code commands your organization uses most often.

On Team and Enterprise plans, an Owner or Primary Owner finds the tab under **Analytics > Claude Code**.